On a help desk call, a new hire says that Claude Desktop can't find a colleague's phone number. The technician wants to know which account is signed in and which permissions it holds.

Three read tools in the local Microsoft 365 connector bear on this. `get_me` returns the signed-in user's own profile, which settles the account question. `get_granted_scopes` lists the scopes (Microsoft Graph permissions) that Microsoft Entra grants the connector for the signed-in user. `search_people` searches for people by name or email address and returns their contact details, and it needs the `People.Read` scope.

The technician has the new hire ask Claude for the granted scopes and looks for `People.Read`, which isn't in the standard read set. To add it, an administrator lists it in the entry's `scope` field, together with the standard scopes to keep, and consents it on the app registration.